**List Slack Channels (Claude Tag, beta Organization API)**

List Slack Channels is an endpoint of Anthropic's beta Organization API. It returns the channels of one Slack workspace that are set up for Claude Tag, ordered newest first by `created_at`.

```
GET /v1/organizations/claude_tag/slack_channels
```

A channel that is not set up does not appear in the result, because Slack holds the full list of a workspace's channels. If the organization owns the workspace only through a Slack Enterprise Grid, the request returns 404 until that workspace is set up.